At two in the afternoon, the Owner of an architecture practice's Claude Team account decided that Claude should stop working in the staff's desktop programs. He flipped the setting off and was about to tell everyone that access had ended.

That message would have been premature. For the computer use beta, which lets Claude take screenshots and work in the apps members approve in Claude Desktop, Anthropic's November 20, 2026 changelog entry says that turning the feature off can take about an hour or longer on Team and Enterprise plans. Until then, Claude keeps the access it had. The same delay applies to changing the App access lists, which block or allow apps.

He should treat Claude's earlier access as still in place until about three o'clock, and possibly later, since an hour is not an upper limit.